**Q: Can a blank field on an RFQ trigger an early no-bid in customer-inquiry-intake? And what about a delivery date that merely looks hard?**

Neither one stops the flow. The customer-inquiry-intake skill in Anthropic's Claude for Manufacturing plugin halts early only on a hard disqualifier, such as the wrong process entirely, and only violations determinable from stated facts qualify. Anything that rests on a missing field becomes a scoring input for the bid/no-bid step, Step 6, because in the skill's words "a disqualifier inferred from a blank is a guess." Softer concerns get the same treatment. Tight but achievable tolerances, an awkward material or a date that looks difficult all carry forward to Step 6 as scoring input.